Jonas wrote a tool server that looks up library books, and he tests it with the client from the Rust version of the Model Context Protocol (MCP) "Build an MCP client" tutorial. The client complains about his tool's result, and he starts hunting for a bug in the client.

He should look at his server instead. The Rust client validates structured tool results against the output schema that the tool declares, and it has two errors for a mismatch:

```text
Tool ... declares an output schema but returned no structured content
Structured content from tool ... does not match its output schema
```

Both mean that the server's result does not satisfy its own `outputSchema`. In the first case, the tool declared a schema but sent no structured content. In the second, it sent structured content that did not fit the schema.